# Decision guide: does the Usage & Cost Admin API fit your need?

The Usage & Cost Admin API exposes an organization's Claude API consumption through two endpoints: a Messages Usage API for token-level data and a Cost API for financial data. Use the questions below to judge whether it suits a project.

**Are you studying past spending or watching it live?** The API suits looking back: spending trends, budget reports and chargeback by workspace. Historical analysis is its design target. It is a poor basis for real-time monitoring.

**Does the report have to include Priority Tier?** If so, the cost endpoints cannot supply the whole picture. Priority Tier follows a different billing model, so its costs are left out of those endpoints.

**Do you hold an Admin API key?** Access depends on a key in the `sk-ant-admin...` format, obtained from Claude Console. With it, costs come from a GET request to `https://api.anthropic.com/v1/organizations/cost_report`, bounded by `starting_at` and `ending_at`. In Python, those timestamps are produced like this:

```python
params = {
    "starting_at": start_time.strftime("%Y-%m-%dT%H:%M:%SZ"),
    "ending_at": end_time.strftime("%Y-%m-%dT%H:%M:%SZ"),
}
```

**Can your consumer tolerate change?** Field names and available options may shift as the API matures. A production integration should always handle values that it does not recognize gracefully.

| Need | Fit |
|---|---|
| Monthly cost report for finance | Good |
| Allocating past expenses by workspace | Good |
| Real-time monitoring of spend | Not its purpose |
| Priority Tier costs | Not in the cost endpoints |